An investor in a private markets fund keeps receiving capital calls and account statements and wonders what kind of company prepares that paperwork behind the scenes. One such company is Alter Domus, a large financial services firm in the EMEA region. Alter Domus administers private markets funds for asset managers and investors around the world, and it runs the accounting, reporting and investor servicing that sit behind each fund. The work is heavily document-based. Its more than 7,000 people spend much of their day reviewing, creating and editing capital calls, distribution notices, capital account statements and the policies that govern how each one is handled. Anthropic features Alter Domus in a customer case study about using Claude to take on more of that documentation.